A document or podcast summarizer built on Claude may be promptable or non-promptable, the two classes that Claude Platform assigns according to what end customers can do. It is non-promptable if it summarizes whatever the end customer links to and nothing else. It is promptable if an end customer can put instructions in the file or episode and Claude follows them.